**Two custom roles disagree about a feature. Does the member get it?**

*One of my engineers has two custom roles through different groups. One grants Claude Code, the other doesn't. I assumed the stricter role wins.*

Among a member's custom roles, a single grant is enough. On a Claude Enterprise plan, provided the feature is enabled at the organization level, a member whose role is "Custom" has it when any of their custom roles grants it. Your engineer therefore gets Claude Code as long as the organization has it switched on.

The "most restrictive wins" rule applies between precedence levels. One such level comes after roles: a granted feature is available unless the member has disabled it in their own settings.